**Q: I'm building a repo reviewer that runs on a schedule with the Claude Agent SDK in Python. How does the second run pick up where the first left off?**

Pass the first run's session id as the session to resume. The Claude Cookbook recipe "Build a scheduled repository reviewer" (published August 26, 2026) does this through `run_review`, its own helper that runs one review and records the `session_id` from the result message. The follow-up call also supplies a follow-up output schema:

```python
second = await run_review(
    repo=REPO_DIR,
    label="run-2",
    prompt=FOLLOW_UP_PROMPT,
    schema=FOLLOW_UP_REVIEW_SCHEMA,
    max_turns=FOLLOW_UP_MAX_TURNS,
    resume_session_id=first.session_id,
)
```

Here `first` is the first review's outcome, and the capitalized names are the recipe's constants. The SDK option behind resuming is `ClaudeAgentOptions(resume=...)`. In the recipe's recorded run, both reviews reported the same session id.